**Strict chats, with unattended jobs that still run**

Hannah runs IT for a newsroom on Claude Desktop on 3P (third-party). She removed permanent tool approvals for everyone, and now editors complain that their morning digest, which runs on a schedule, reuses none of their approvals. She does not want to loosen everyday chats to fix it.

Two keys together solve this. With `mcpPersistentAlwaysAllowEnabled` off, the persistent "Always allow" option for MCP tools is gone. Setting `mcpScheduledTaskApprovalLifetimeDays` to 1 or more brings the persistent option back for scheduled tasks only:

```json
{
  "mcpPersistentAlwaysAllowEnabled": false,
  "mcpScheduledTaskApprovalLifetimeDays": 14
}
```

A scheduled task can then reuse an approval for 14 days before asking again, while approvals outside scheduled tasks stay per-call or session-scoped. A value of `0` does not restore the option.